**Q: I've written rule-based support bots for years, and my instinct is to script an exact reply for each situation in my Claude prompt. Is tighter always better?**

No. A prompt for a Claude customer support agent has to meet two needs together. It must supply enough direction and context for Claude to respond appropriately, and it must leave enough flexibility for Claude to handle a wide range of customer inquiries.

Anthropic's car insurance example shows the direction and context side: a short role definition, static company and product information, and at least 4–5 sample good interactions that guide responses. When you review your own prompt, check both needs: whether Claude has the information to answer well, and whether it has room to deal with inquiries you didn't write out.